**Which parts of anthropic-sdk-go are still MIT-licensed**

Two kinds of code in the anthropics/anthropic-sdk-go project keep the MIT License: releases that came out before the project moved away from MIT, and contributions from third parties that were merged ahead of that move. Apart from those exceptions, the terms covering the Anthropic SDK for Go are those of the Apache License, Version 2.0.